**Avoiding double-counted time when estimating Managed Agents runtime cost**

When several threads of one Claude Managed Agents (beta) session are running at the same moment, active time can be measured in two ways. One way sums every thread's individual active time, and the session object reports that result as `stats.active_seconds`. The other way counts a stretch of overlapping activity a single time, and it is reported as `usage.active_seconds`. Pricing of the session's runtime follows the second measure. A cost estimate should therefore read the value under `usage` and leave aside the identically named field under `stats`.